Before deleting the Kubernetes Secret that holds a leaked connect token on a Helm install of a Claude Enterprise MCP tunnel, confirm that no pod still reads it. The new Secret's name must be the only one printed by this command, shown for an install named `mcp-tunnel`:

```bash
kubectl -n mcp-tunnel get pods -l app.kubernetes.io/instance=mcp-tunnel,app.kubernetes.io/component=gateway \
  -o jsonpath='{..env[?(@.name=="TUNNEL_TOKEN")].valueFrom.secretKeyRef.name}'
```

It selects the gateway pods and extracts the Secret name behind each one's `TUNNEL_TOKEN`. Once the check passes, remove only the old Secret you recorded earlier. The Secret called `mcp-tunnel` stays.